Speed-to-lead, a skill in Anthropic's Small Business plugin, lists five things for Claude to examine when drafting lead qualification criteria from a business owner's closed-won HubSpot deals and paying QuickBooks customers. They are the services that won deals actually involve, the size and type of customer, the geography and how far the owner realistically travels, the deal sizes worth the owner's time, and the patterns that show up in deals that were lost or refunded.